**How token counts are obtained behind a gateway on Amazon Bedrock**

Both `/context` and large file reads in Claude Code need token counts. Behind a Claude apps gateway on Amazon Bedrock, those counts once came from a model request of one token. The 2.1.295 release of October 8, 2026 improved this by having the gateway ask AWS's CountTokens API. An operator has one step to take before the gateway can use it: grant `bedrock:CountTokens`.